**Q: I just cloned anthropics/anthropic-sdk-csharp. Which commands do contributors use, and what should I run before I push?**

The Anthropic C# SDK's entry points are five scripts, `./scripts/{bootstrap,build,test,format,lint}`, which the repository's CONTRIBUTING.md describes. The `build` script compiles two solutions: `Anthropic.sln` and `examples/Anthropic.Examples.sln`. Before pushing changes to C# files or project files, run `format` and `lint`:

```bash
./scripts/format
./scripts/lint
```

The repository's CLAUDE.md asks for those two steps on project-file changes as well as on C# code changes.